Listeners and delegates should be registered before any actions are taken in a Zoom Contact Center Android integration. That registration comes second, together with getting the channel service, once the SDK context has been initialized early. Authentication or login follows where it is required. The last stage is to start or fetch the channel UI and handle transitions in engagement status. The Contact Center Android 5-Minute Preflight Runbook, part of the Zoom plugin for Claude, prescribes this lifecycle order.